A platform engineer maintains one skill that colleagues use in chat, while coding, in Cowork and inside Office apps. She wants to know which record describes each place for a single day.

The Claude API's beta Analytics API keeps a separate object per surface, each holding activity metrics for a single skill on a given day:

- `BetaAnalyticsSkillChatMetrics` covers Claude.ai.
- `BetaAnalyticsSkillClaudeCodeMetrics` covers Claude Code.
- `BetaAnalyticsSkillCoworkMetrics` covers Cowork.
- `BetaAnalyticsSkillOfficeMetrics` covers Office Agent, broken out by Office product.

To compare surfaces, she reads the four objects side by side for the same skill and day. The Office object differs from the other three: its Office Agent activity is divided by Office product, so she can see how the skill was used in each product.